**White or near-black labels on a colored chart fill**

Whether a label placed inside a colored chart fill should be white or near-black is a question Claude Code has had guidance on since version 2.1.309. Text contrast may be measured with APCA, though WCAG 2 ratios stay in use wherever AA conformance is required. A function taking the text and the background was added to the palette validator scripts:

```
apca(text, background)
```

All of this belongs to the bundled dataviz skill.